Creative work produces more than one kind of value, and Claude Academy's course AI Fluency for Creative Work names three: the experience a piece produces (Creative Expression), the relationship it facilitates (Human Connection), and whatever makes it unlike any other work (Distinctiveness). The framework that groups these three together is called the Creative Value Lens, and learners meet it as the course's first analytical tool.